**Q: How do I stop Claude from running filtering code on fetched pages without dropping back to the oldest web fetch version?**

Set `"allowed_callers": ["direct"]` on the web fetch tool definition. The behavior you describe is called dynamic filtering: Claude writes and runs code that filters fetched content before it enters the context window. It is used by `web_fetch_20260209` and later versions, and this setting turns it off. Here is an entry for the `tools` array of a Messages API request:

```json
{
  "type": "web_fetch_20260318",
  "name": "web_fetch",
  "allowed_callers": ["direct"]
}
```

The setting is also relevant to zero data retention (ZDR), since dynamic filtering is the reason these versions are not eligible for Legacy ZDR or EFS ZDR by default.